A Mac or Linux machine without `git` still needs a `build-with-claude` directory before a Code-with-Claude Makers Cardputer can be onboarded. It gets one by streaming the archive of moremas/build-with-claude from GitHub through `tar` and renaming the result with `mv`:

```
curl -L https://github.com/moremas/build-with-claude/archive/refs/heads/main.tar.gz | tar xz && mv build-with-claude-main build-with-claude
```

This is the macOS / Linux variant that Claude is told to use by `/maker-setup`, the slash command of the cwc-makers plugin in the anthropics/claude-plugins-official repository.